**Q: Which file in the eval-audit-and-sweep skill explains how to set up the model comparison, and what does it cover?**

That is `references/sweep.md`. The eval-audit-and-sweep skill, from Anthropic's anthropics/cwc-workshops repository, tells Claude to read it before acting on Phase 2, the sweep of an eval across models and inference parameters. It covers four things: choosing the grid of model and parameter combinations, instrumenting per-cell metrics for each combination in that grid, plotting the results, and stating a one-sentence recommendation. The file also links out to harness-specific companion files where they exist. The workshop folder includes `references/tau2-bench.md`, for example, which holds sweep specifics for tau2-bench.